**`view=full` on list operations**

Setting the `view` query parameter to `full` on a list operation in the Claude API's beta memory store endpoints caps each page at 20 items. `view` is the parameter that controls whether a returned `memory` or `memory_version` includes its `content`. List operations default to `basic`, so the 20-item ceiling applies when you request `full` explicitly on a list call.